**Is context editing Opus-only? The examples I've come across use claude-opus-5-6.**

It isn't restricted to Opus. Context editing, the Claude API feature that selectively clears tool results or thinking blocks from a growing conversation, is available on all supported Claude models. The supported list includes `claude-opus-5-6`, and it also has Sonnet models such as `claude-sonnet-5-6` and `claude-sonnet-4-6`, Haiku models such as `claude-haiku-5-5` and `claude-haiku-4-5-20251001`, and Fable and Mythos models such as `claude-fable-5-2` and `claude-mythos-5-2`. The feature is in beta, so requests need the `context-management-2025-06-27` beta header whichever of these models you choose.